**`GET /schedules/{id}` in the PagerDuty REST API**

`GET /schedules/{id}` returns one PagerDuty schedule. The pagerduty-api skill reference in Anthropic's claude-tag-plugins repository names three parts of the response. `schedule_layers[]` holds the raw rotation config, `overrides_subschedule` is also present, and `final_schedule` shows what is actually in effect after overrides. The `since` and `until` parameters take ISO-8601 values and scope the rendered entries, and the call accepts `time_zone` as well.

```
GET /schedules/{id}
params:   since, until, time_zone
response: schedule_layers[], overrides_subschedule, final_schedule
```